Three hours into a Claude Code conversation about a mobile app, Amara considers hopping to another model for a second opinion. She wants to know what the hop does to everything discussed so far.

Claude Code switches models mid-session with the `/model` command. In Claude Code each model has its own prompt cache, so the newly chosen model can't draw on what was cached for the previous one. The first request after the switch re-reads the whole conversation uncached, which in Amara's case means all three hours of it.

If she goes ahead, `/model` is the right tool, since Claude Code reads the `model` settings key only at session start and a file edit wouldn't reach the running session. `/model` normally saves the choice as her default for new sessions. Pressing `s` on the model's row switches for the current session only.